A backend engineer is scripting session creation for an internal assistant and has to hand-write the JSON that tells the platform which persistent notes to attach. He wants to know which keys belong in it and which he can omit.

For Claude Managed Agents, that JSON is the memory store resource object passed with `--resource` to `ant beta:sessions create`. As shown in Anthropic's "Agents that remember" workshop, it sets `type` to `memory_store` and names the store in `memory_store_id`. Two further fields, `prompt` and `access`, are optional. The `prompt` text is injected into the system prompt to steer how the agent uses the store. The workshop's own example fills in all four and sets `access` to `read_write`:

```bash
MEM_RESOURCE='{"type":"memory_store","memory_store_id":"'"$MEM"'","prompt":"Track which CwC sessions I have attended, resource links I mention, and anything I flag to follow up on.","access":"read_write"}'
```

Here `$MEM` is the ID returned when the store was created.